`anthropic-workspace-id` appears on Claude API responses whether or not the workspace involved is the organization's default one. Its value is the ID of the workspace that the request's credential resolved to:

```
anthropic-workspace-id: wrkspc_01AbCdEfGhJkLmNpQrStUvWx
```

A credential that resolves to the default workspace does not cause the header to be dropped, so the default workspace is reported by its ID in the same way as any other workspace.